A beekeeping-supply shop runs a product Q&A assistant on the Claude API. In January the developer had only the repository to look at, in February the owner mentioned the monthly bill, and in March access to the usage and cost reports arrived. Each time the owner asked what prompt caching could save at most.

That maximum is the lever's savings ceiling, and the unit for stating it changes with the evidence. January's pure code read supports only a relative bucket, such as "largest", "medium" or "small", or an order-of-magnitude band. February's bill total supports a percentage of the current bill, the same unit that app-side `usage` logs would allow, with dollars confined to a parenthetical. March's usage and cost reports support a dollar range labeled `measured`. Keeping the three units apart means the owner can tell an estimate from a measurement at a glance.